**Managed settings and Claude Code's wildcard warning**

Managed settings can be the origin of a `Bash` allow rule that triggers Claude Code's "has a wildcard before the rest of the command" warning. In that case the parentheses in the full warning read `managed policy settings`, and selecting the rule in `/permissions` shows `From enterprise managed settings` in its details. You can't clear this warning yourself. Forward it to whoever maintains your managed settings.